To cover accessibility, a developer handoff produced with Anthropic's design plugin is meant to state the focus order, the ARIA labels and roles, the keyboard interactions and the screen reader announcements for the design. Those four items are what the "Accessibility" heading lists in the `design-handoff` skill, which generates handoff specs and is kept in the anthropics/knowledge-work-plugins repository on GitHub.